**`prefix_diff.py` flags a model switch in my logs, yet the Claude API accepted that same request. Which do I believe?**

Confirm it with the probe before treating it as a bug. The diff script from the preserved-thinking migration tooling handles one multi-model case: a round trip through a model that doesn't run the prefix check, recognized by its Claude API ID, where the return undoes a change to `system` or `tools`. That it passes.

Beyond that case, the script does not know which models read each other's `thinking` blocks. With per-model `system` or `tools`, it flags the first switch, and it flags a return that replays new blocks from the other model, even where the API accepts them. Those findings may be false alarms, and the probe settles them.